# Decision Guide: Is a Screen-Level Workaround Justified?

A screen-level workaround is an automation that depends on a vendor's interface. In the build-connector skill of Anthropic's Small Business plugin (repository anthropics/knowledge-work-plugins), it comes last among four ways to connect a tool.

**Have the earlier options failed?** The skill's order of preference is an existing Claude connector or MCP server first, a Zapier connection second, a scheduled export third, and the screen-level workaround fourth. Claude is told to favor the boring option, because a small business owner has no way to debug a clever integration when it fails later. The workaround is considered only when everything else has failed and the need is real.

**Are all three conditions met?** The skill calls this path fragile by nature: vendors change their interfaces without warning, and each change breaks it. It is appropriate only when:

- The data cannot be reached another way.
- The need matters enough to justify the maintenance.
- The owner understands that it will break, and roughly how often.

**Would a manual export do?** The skill gives Claude plain wording for raising this alternative:

```
This would work, but it's held together with tape — any interface change on
their side breaks it, and you'd have no warning beyond the data stopping.

Before we go there: can you export this manually once a week? Less clever,
but it'll still work next year.
```

According to the skill, advising the manual export instead of the fragile automation is usually the right call, and owners respect being told.